**I'm new to identity verification. If I connect Didit to Claude, how does it confirm that a person is who they say they are?**

Three methods are named in Didit's Claude marketplace listing: ID checks, biometric liveness and face matching. The Didit MCP server, the component that gives Claude access to Didit's identity and fraud stack, uses them to verify the identities of individuals, and you ask for that work in natural language. Businesses are handled with a different set of methods, which the listing gives as registry lookups, beneficial owners and officer data.